**Q: Our platform team is writing one internal guide for Okta-to-Claude federation across several languages. Is there a list of where the Okta token gets plugged in for each Anthropic SDK?**

A: Each SDK has its own name for the option that receives the Okta token in Workload Identity Federation:

| Language | Option |
|---|---|
| Python | `identity_token_provider` |
| TypeScript | `identityTokenProvider` |
| PHP | `identityProvider` |
| C# | `IdentityTokenProvider` |
| Go | `option.WithFederationTokenProvider()` |
| Java | `IdentityTokenConfig` |
| Rust | `.identity_token()` |

Changing the letter case of the Python name won't get you there in every language. PHP drops the word "token", and Go, Java and Rust use different wording. Where the option accepts a token provider, your guide should say that the provider must return a fresh Okta token on each call, because the SDK invokes it each time the Anthropic access token approaches expiry.